**Workspace labels, team labels and label groups in Linear**

For a Linear label that belongs to the workspace rather than to one team, leave `teamId` null when creating it. Label groups are handled through `parentId`. Both values sit alongside `name`, `color` and `description` in the input to `issueLabelCreate`. On the reading side, adding a `team` filter turns the workspace label list into a team-scoped one, and the field for that list is `issueLabels(filter, first)`. Anthropic's linear-api skill, in the claude-tag-plugins repository, describes this behavior of Linear's GraphQL API.

```graphql
issueLabelCreate(input: {name, color, teamId, parentId, description})
```